**Our Claude assistant covers only tax topics. Surely sticking to one field makes it non-promptable?**

Covering one field isn't enough. On Claude Platform, a domain or company-data assistant is promptable if end customers can ask in their own words and get Claude's answers as written, even when it covers a single field or only their company's documents. It is non-promptable only if it does all three of these: it answers solely from sources you control, it checks each reply against those sources, and it declines everything else. If your users type free-form tax questions and read Claude's replies as written, your assistant is promptable.